To see what "premium" companies in a peer group trade at, an analyst can read the 75th percentile of a valuation multiple such as EV/EBITDA (enterprise value over EBITDA). An average gives one number, while quartiles show how the values are distributed. That is the explanation for why quartiles matter given by comps-analysis, the comparable company analysis skill in the anthropics/financial-services repository from Anthropic.